**The `scope_id` filter in the Files API**

`scope_id` is a query filter on `/v1/files` that lists the output files of one Claude Managed Agents session when it is set to that session's ID. A listed file is then downloaded from its content endpoint:

```
/v1/files?scope_id=<session_id>
/v1/files/:id/content
```

Although the Files API is out of beta, this filter is the one part of it that still requires the header `anthropic-beta: managed-agents-2026-04-01`.